**Q: Launching `claude remote-control` from a script with output redirected. It dies with `Workspace not trusted`. Cause?**

Two conditions are combining: the directory isn't trusted yet, and the command has no terminal to ask you in. Normally, starting Claude Code's Remote Control in an untrusted directory brings up the question `Trust <directory>? [y/N]`. If either standard input or standard output isn't a terminal, `claude remote-control` can't put that question to you, so it exits with the `Workspace not trusted` error. Run the command once in a real terminal from that directory and answer `y`, which saves the choice. This doesn't work for your home directory, where the answer isn't saved.